`client.beta.sessions.events.send` carries the outcome in the two-call pattern of Claude Managed Agents (beta), because an outcome (a rubric-graded goal) is not a field of `sessions.create()`. The first Python SDK call creates an ordinary session, and the second delivers the `user.define_outcome` event to it.

```python
session = client.beta.sessions.create(
    agent=AGENT_ID,
    environment_id=ENVIRONMENT_ID,
)
client.beta.sessions.events.send(
    session_id=session.id,
    events=[{
        "type": "user.define_outcome",
        "description": "Build a DCF model for Costco in .xlsx",
        "rubric": {"type": "text", "content": RUBRIC_MD},
    }],
)
```